Refining work over several rounds with Claude often means that most of each Claude API request stays the same. A user might ask for a summary of a long text and then request more focus, with the long text unchanged underneath. Constant base content plus changing refinements is the pattern of iterative editing, and it meets the condition that the same content be sent repeatedly. Tasks like this are a strong use case for prompt caching.